**Three shortcuts in quoting, compared with what the plugin recommends**

The bid-comparability reference of the supplier-quote-request skill, in the Claude for Manufacturing plugin, identifies several practices that leave a buyer worse placed. Three concern tooling and volume. NRE below means non-recurring engineering charges.

| Shortcut | Consequence | Recommended practice |
|---|---|---|
| Tooling folded into the piece price | The supplier looks expensive at a low quantity and cheap at a high one, for reasons the buyer cannot see | Tooling and NRE priced separately |
| Tooling ownership left unstated | Ownership decides whether a second source is possible later | Ownership stated in the bid |
| Forecast inflated to lower the price | The supplier quotes a price it cannot hold | An accurate forecast, never inflated |

The first shortcut distorts the price comparison itself. The reference's illustration is a supplier who buries $8,500 of tooling in the unit price at 1,000 pieces. That bid appears costly at 1,000 and inexpensive at 10,000, and nothing in it explains the swing.

The second affects later options. A second source is another supplier able to make the same part, and who owns the tooling at the end determines whether one is even possible. For that reason the reference says ownership "matters as much as the price."

The third is the buyer's own doing. An exaggerated forecast ends in renegotiation, and the timing works against the plant: it usually arrives once the alternate source has already been qualified and the leverage has moved, which the reference describes as the worst possible moment.